**Our startup script fails if `ZOOM_CLIENT_ID` or `ZOOM_CLIENT_SECRET` is missing. I assume the Probe SDK diagnostics page should enforce the same check?**

It should not. The probe-sdk skill reference in the partner-built Zoom plugin (GitHub repository anthropics/knowledge-work-plugins) gives this instruction: "Do not require `ZOOM_CLIENT_ID`, `ZOOM_CLIENT_SECRET`, or account-level OAuth tokens for core Probe diagnostics." All three are ruled out as prerequisites: the client ID variable, the client secret variable and any account-level OAuth token. According to the same reference, Zoom's Probe SDK needs no Zoom Marketplace credentials for core diagnostics, so the diagnostics page should be able to run with those values unset. The instruction is limited to core Probe diagnostics.